**Biggest page I can request from Claude's usage and cost analytics? Sizing a buffer.**

`limit` goes up to 1,000 and defaults to 20. On the beta Usage and Cost Analytics endpoints (`/v1/organizations/analytics/usage` and `/v1/organizations/analytics/cost`) it counts rows, where a row is one combination of the values you grouped by, per time bucket if you set a bucket width.

Don't size the buffer at exactly `limit`, though. When you split `/cost` by `cost_type` or `token_type`, the extra rows that the split adds don't count toward `limit`, so a page can hold more rows than the number you asked for. Larger results continue on further pages while `has_more` is true.